Someone pasted an unlabeled API key into the secrets file of a newsletter-writing tool months ago. The tool works, but nobody remembers which of the organization's workspaces the key belongs to.

One call to the Claude API settles it. On August 11, 2026, the API gained the `anthropic-workspace-id` response header, which carries the ID of the workspace that the request's API key or access token resolved to. The value starts with `wrkspc_`:

```
anthropic-workspace-id: wrkspc_...
```

The developer sends a request with the mystery key and reads that header from the response. It is present for the organization's default workspace as well, so the check works even if the key was never tied to a workspace the team created.